Darnell runs a script to chart which files in his project import which others. It finishes without complaint and reports no links at all, though the package has several files. He is tempted to accept the tidy result.

The same thing happened in Step 1 of Run 1 of the Claude Code Migration Kit (2026-06-10, toml 0.10.2, Python to TypeScript). During the trial of depmap, the kit's dependency-map script, `--root` was pointed at the package directory instead of the repo root. The script silently produced 0 edges, which the run notes describe as "a wrong map that looks like a clean map." The kit was fixed afterward, and the script now warns when it finds 0 edges with multiple files. Darnell's remedy is to check where `--root` points and set it to the repo root.